**Skills, practices and standards in the plugin-dev workflow**

Anthropic's `/plugin-dev:create-plugin` command, which builds Claude Code plugins step by step, pursues quality in three ways: it loads reference skills at set phases, it prescribes practices, and it sets standards for the result.

The first mechanism is skill loading. A skill here is a package of guidance from the plugin-dev toolkit. Phase 2 (Component Planning) uses plugin-structure. Phase 5 (Component Implementation) draws, as needed, on skill-development, agent-development, hook-development, mcp-integration and plugin-settings. A sixth skill, command-development, is reserved for plugins that use the legacy `commands/` layout. Phase 6 (Validation & Quality Check) lists no skills for Claude to load, because the agents use skills automatically.

The second mechanism is a set of seven best practices. Four concern writing: descriptions of skills take the third person, skill bodies take the imperative form, instructions are written for Claude and not to the user, and trigger phrases are strong. The other three are `${CLAUDE_PLUGIN_ROOT}` for portability, progressive disclosure (lean skills backed by references and examples), and a security-first approach that uses HTTPS and avoids hardcoded credentials.

The third mechanism is a list of quality standards that every component must meet. A component follows plugin-dev's patterns, uses correct naming conventions, includes working examples and is properly documented. Skills and agents must also have strong trigger conditions. Two standards concern proof rather than form: the component has been validated with utilities, and it has been tested in Claude Code.